**What format should a plugin upload be in?**

*Do I have to zip my plugin before sending it to the Plugins API? Mine bundles an MCP server package and a small zip of templates.*

Zipping is optional. When you create a plugin or a version through the Plugins API (Claude Enterprise organizations only), you send either individual files or a single archive. An archive is a ZIP file named with a `.zip` or `.plugin` ending, and it may wrap its contents in one top-level folder. It has to use DEFLATE or STORE compression, with no encryption and no symbolic links.

Your templates file will be refused: the upload can't contain a file whose name ends in `.zip`, so unpack it first. The packaged MCP server is fine, because `.mcpb` and `.dxt` files are allowed.